**Reading a colleague's Claude Managed Agents client, I see the same `/events` URL used in two functions that do opposite things. Copy-paste bug?**

No, that is how the API is laid out. The path `/v1/sessions/{session_id}/events` carries traffic both ways, and the HTTP method picks the direction:

```
GET  /v1/sessions/{session_id}/events    ListEvents
POST /v1/sessions/{session_id}/events    SendEvents
```

`GET` reads from the session and returns its events page by page, which suits polling. `POST` writes to the session, delivering events such as a user message or a tool result. The Python and TypeScript SDKs give the two directions separate names, `client.beta.sessions.events.list` and `client.beta.sessions.events.send`. If your colleague's client speaks HTTP directly, both requests must include the beta header `anthropic-beta: managed-agents-2026-04-01`.